A site goes down at a small publishing company, and Omar, its only operations engineer, realizes he never got around to configuring the Slack helper his workspace added. He asks for an investigation anyway.

The claude-tag-oncall plugin for @Claude Tag works standalone, and better after setup. Every skill first looks for the oncall memory that the `oncall-init` skill saves, which is one file for the workspace with one section per team. Skills use whatever is there: channel naming patterns, rotation and services, which tools Claude can reach, runbooks and dashboards, and how the team runs incidents. Omar's workspace has no oncall memory yet, so the plugin works from what the channel shows and offers setup once. He can later run `oncall-init` once in his team's monitoring channel to save that context.